**Avoiding re-uploading a heavy conversation to Claude**

On an ordinary multi-turn Claude API conversation, every call uploads the entire history again for the API to validate and tokenize. That repeated upload becomes more of a burden once the conversation holds scanned pages, attached documents, or hundreds of tool results from an agent loop. The beta feature that removes it is called message threads: the server stores the earlier turns, and the client stops resending them. The fuller the conversation gets, the more each call is spared.